**Questions about the fields in Claude Tag rule events**

These answers cover the Activity Feed events for domain entries in a Claude Tag Bundle. The Claude Tag API is a beta for Claude Enterprise organizations only, and changes are recorded while the Compliance API is on.

**Which events describe a domain entry that was added or edited?**
`ccr_agent_proxy_rule_created` is recorded when the entry is added, and `ccr_agent_proxy_rule_updated` when it changes. "Proxy rule" is the feed's name for a domain entry, or for the hosts and paths that get a Bundle credential.

**Do the values come from before or after the edit?**
They come from after it. Both events describe the entry as the change left it.

**Can `hosts` be trusted as the full list?**
Check `hosts_truncated` first. The `hosts` field holds the entry's hosts, and a value of `true` in `hosts_truncated` means that a long list was cut.

**Does an empty `ports` field mean that no port matches?**
It means the opposite. Both `ports` and `methods` are empty when the entry matches all of them. A list of ports can also be shortened, in which case `ports_truncated` is `true`.

**Is there another reason for empty fields?**
Yes. When an organization uses a customer-managed encryption key, or couldn't be checked for one, the events leave out details. IDs remain, but fields such as `hosts` and `methods` are empty whatever changed.

**An event shows `path_pattern_count` as 3. What are the three patterns?**
The event can't say. That field only counts the entry's path patterns, and rule events never hold their text.